**`codeSessionRetentionIncludeSshAndWsl` and the Claude Code process on the host**

`codeSessionRetentionIncludeSshAndWsl` (Claude Desktop 18.19841.0 or later) lets Claude Desktop on third-party (3P) delete idle SSH and WSL Code sessions, and it affects processes as well. On an SSH host that the app is connected to, the app first ends the session's Claude Code process if it knows of no work in that process. Any work that the app can't see ends with the process. In WSL, the app doesn't end the process. A connection can exist without a user opening a session, because the app reconnects at startup to the most recently used hosts, however long ago that use was.